A short formative math check needs a handout for students and a guide for the teacher, and both can be built on one HTML skeleton: a `<!DOCTYPE html>` declaration, `<html lang="en">`, a head with `<meta charset="UTF-8">` and the viewport meta, and a `<style>` block. The handout is titled `CFU: [Topic]` and combines base and student CSS rules, while the guide is titled `CFU: [Topic] — Teacher Guide` and combines base and teacher rules. These two templates are set out in `references/output.md` of the `k12-check-for-understanding` skill, part of Anthropic's `anthropics/k12-teacher-skills` repository on GitHub.